**Q: Can Claude's Customer Support plugin sort incoming tickets for us? Which command?**

Yes, and the command is `/triage`. In the Customer Support plugin from the Claude marketplace, `/triage` categorizes tickets and routes them. Triage here means the first sorting of incoming tickets, and the plugin does it in two ways: it applies structured categorization, and it makes a priority assessment. A support team that runs `/triage` on a new ticket therefore gets help deciding what kind of issue it is, how it ranks in priority and where it should go next.